**A vault is attached, yet the MCP server receives no token**

When an MCP (Model Context Protocol) server sees a Claude Managed Agents session connect with no credential, compare two URLs: the `url` in the agent's `mcp_servers` entry and the `mcp_server_url` on the vault credential. Attaching a vault is not sufficient; one of its credentials has to match the server's URL. Where none does, for example because the paths differ, the connection is attempted unauthenticated.